**Q: We've had Claude API keys running in production for a long time. Now that the Claude Console supports expiration dates, did our old keys get one added? Should I be rushing to check?**

Your existing keys were not changed. When Anthropic added expiration dates for API keys in the Claude Console, keys that already existed stayed as they were, so the feature did not put an end date on them. The expiration choice, which is a preset, a custom duration, or Never, appears when you create an API key or Admin API key. If you want to confirm a particular key's expiration programmatically, read `expires_at` in the Admin API.